A logistics planner asks Claude to optimize delivery routes, a job that takes minutes. When the routes are ready, Claude is sometimes midway through address lookups and sometimes has already finished speaking. The developer needs to know where the output belongs.

With async tools on the Claude Messages API, the routes are a late result: a `tool_result` block for a call first answered with `status: "running"`. Its placement depends on Claude's last response:

- If that response had tool calls, put the late result in the `user` message that answers them, beside the address lookup results.
- If that response ended the turn, the late result can be the whole `user` message, unless the response was empty.

An empty response has its own handling, as does a response with a server tool call or MCP connector call that has no result yet.